**Worked example: "port our Python CLI to TypeScript"**

Suppose a team has installed the `code-migration` skill from Anthropic's Claude Code Migration Kit (anthropics/code-migration-kit-with-claude-code) and asks Claude to "port our Python CLI to TypeScript". Moving a codebase between languages is what the skill is for. Had the team wanted one file converted, or incremental JS→TS adoption, the skill would not apply; it says the latter needs no machinery.

Assume feasibility has been signed off and the team's tests drive the CLI through its public surface. That suite qualifies as the judge, the check that runs against both old and new code, and it is carried to Step 6. Without a judge, the skill forbids starting Step 1, since the migration would have no exit condition.

With feasibility and the judge approved, Step 1 calls for Claude to adapt a `scripts/depmap_*` script to the Python ecosystem under `prompts/01`. Next, `templates/RULEBOOK.md` is copied to `migration/RULEBOOK.md` and drafted together with the team, who own the policy decisions while Claude surveys the code for facts. `prompts/02` produces the gap inventory. Each piece stops at a sign-off gate.

Ahead of the stress test, Claude must read the posture in §0 of the rulebook. The kit defaults to structure-preserving migrations: same architecture, same data structures, new language. If this team had chosen a redesign instead, the stress test's bakeoff would be invalid, and Claude would substitute adversarial design-doc review and explain the reason.

Later, imagine one failure appearing for the third time. The skill classes that as a rule bug, so Claude is to quit patching instances, queue an amendment to the rulebook and propose regenerating the affected slice.